Claude Duet, Anthropic's proactive agent for work, left research preview on December 10, 2026. Anthropic announced that day that it was available with no waitlist in more than 150 countries, on iOS, Android, Mac, and the web, for Pro, Max, Ultra, and Team subscribers. The EEA, the UK, and Switzerland were excluded, and Anthropic said it was working to add support there. Enterprise plans could request private beta access by reaching out to their account team or by filling out the contact sales form.